**Is the Agent SDK only for local scripts?**

*I thought the Claude Agent SDK was meant for my laptop. Does Anthropic say anything about containers or serverless?*

It isn't limited to your laptop. The Claude Agent SDK is a standalone package for embedding Claude Code's autonomous agent loop in your own applications, and you can deploy it as a service. Anthropic's guide "Hosting the Agent SDK" addresses both of the deployment styles that you named: containers and serverless.

Two other points are useful when you plan a deployment. The TypeScript and Python SDKs each bundle a native Claude Code binary, so most installs need no separate Claude Code install, though some do. Session storage is also available for persisting sessions to your own backend.